The **Preferred browser** setting tells Claude whether to open Claude Desktop's built-in browser or Claude in Chrome first, but it doesn't bind Claude to that browser. Whenever the preferred one is unavailable, Claude carries on with the other. An explicit request is handled differently: if the user asked for a particular browser by name, Claude checks with them before it switches.